**From proposed process to hours in claude-for-manufacturing**

Hours are not derived from the plant's proposed way of making a part until that proposal has been confirmed at Gate 3, where the estimator rules on a claude-for-manufacturing geometry estimate. Every step of the proposal records `op_seq`, a `description`, a `machine_class`, the `features` rows it cuts, its `assumptions`, a `source_ref` and whether it is an `outside_process`, which is a boolean. A step done off the machine leaves `setup_seq` null. The contract requires this list of steps and names it `operations`.